The Compliance API exposes directory and configuration data for Claude Enterprise. A Claude Enterprise tenant has one parent organization with linked claude.ai and Claude Console organizations, and the API lists those linked organizations, their members, roles, and directory groups. It also reads each organization's effective settings, meaning the settings in force there. These endpoints require a Compliance Access Key with the relevant scope; for a key covering the parent organization, the directory endpoints return data from every linked organization.